**Claude Duet can already see my deadlines through my connected apps. Doesn't that mean it knows what to prioritize?**

Deadlines are only part of the picture. Claude Duet, a proactive agent, can see them in your connected apps, but a due date doesn't reveal which item matters most to you or how you like to communicate. Only you know those things.

Sharing them pays off, because Claude Duet is better able to help you reach your goals once it knows your preferences. If two items are due the same day, say which one is urgent and why, and say whether the other can wait. Tell it, too, how you'd like replies presented.